**Several `github_repository` entries in `resources` (Managed Agents, Ruby SDK)**

The `resources` array of `client.beta.sessions.create` can contain more than one `github_repository` entry, so a single Claude Managed Agents session can mount multiple GitHub repositories. Every entry is written out in full, carrying its own `url`, `mount_path` and `authorization_token`.

```ruby
resources = [
  {
    type: "github_repository",
    url: "https://github.com/org/frontend",
    mount_path: "/workspace/frontend",
    authorization_token: "ghp_your_github_token"
  },
  {
    type: "github_repository",
    url: "https://github.com/org/backend",
    mount_path: "/workspace/backend",
    authorization_token: "ghp_your_github_token"
  }
]
```